**Q: A tool result is a tool result, right? I'm choosing between a custom tool and an MCP tool to hand links to my agent on self-hosted Claude Managed Agents.**

For `web_fetch`, the two are treated differently. URLs returned in a custom tool result may be fetched. URLs that appear only in an MCP tool result may not.

Three other origins are valid besides custom tool results: user messages, search results and fetched pages. System prompts and files are excluded, like MCP tool results. So if the agent needs to open the links that your tool returns, a custom tool works directly. With an MCP tool, you would have to send each URL in a user message.